To decide what to build next, the two founders of a chronic illness app talk with their users daily, at a rate of five to ten calls a day. The company is Juno, which makes a Claude-based health assistant that people speak or write to about their symptoms. This practice is reported in Anthropic's customer case study, which puts Juno's user base at more than 100,000.